An engineer responsible for API costs at a grocery chain wants to know which parts of her assistant's prompt are marked for caching and where the details that change on every request are inserted.

In Anthropic's anthropics/commerce-agents repository, both decisions are made in `prompt_assembly.py`, a module of the `commerce_common` package shared by the shopping agent and the merchant agent.

Cache breakpoints go in three places: the static system block, the tool array and the newest persisted message.

Per-request context is placed according to the model. It goes in a system message after the user's message each turn, or, on earlier models, in a second system block. The module also holds the clock for that context.

When she compares request payloads across models and sees the per-request context in different positions, this module explains the difference.